**My runner image build dies at the Agent Proxy CA step. I put our whole CA chain in one .crt file. Is that the cause? And can I add a new CA without dropping the old one?**

Yes to both. The Dockerfile lines for Claude Code's self-hosted Agent Proxy (public beta) include these checks:

```dockerfile
 && ! grep -q 'PRIVATE KEY' ./*.crt \
 && (for f in ./*.crt; do [ "$(grep -o -- '---BEGIN' "$f" | wc -l)" = 1 ] || exit 1; done) \
```

A file with a private key, or with several certificates, fails the build. Split the chain into one `.crt` file per certificate and list each on the `COPY` line.

A new certificate authority can sit beside the old one under a different name on that line, for example `serving-ca-new.crt`. Whenever the CAs change, replace the runners that are running.